**Q: Budget meeting tomorrow. Finance wants cheap, support wants correct, and customers want fast. Is there one Claude model I can propose for our customer service agent without picking a side?**

Propose Claude Opus 5.6. Those three demands match the three factors you trade off when choosing a Claude model for support chat: cost, accuracy and response time. Claude Opus 5.6 is the recommended starting point because it balances all three, so each group in the room gets a model chosen with its concern in mind. Present it as the place to begin. If testing later shows that replies arrive too slowly, you can reduce the effort level on Claude Opus 5.6 first and consider Claude Haiku 5.5 after that.